When Fable 5 shifted to usage credits (payment for usage beyond the plan) in July 2026, some Claude users qualified for a single credit. That group was made up of eligible Pro subscribers and Team standard seats, and it left out standard seats on seat-based Enterprise plans. Nobody should expect a matching one-time credit for Claude Fable 5.2 or Claude Fable 5.1, because none exists. The offer is called the Claude Fable 5 one-time free credits promotion.